**Reading a `chan_` ID, and what an upgrade does to IDs**

A `chan_` ID names a claude.ai project in the new projects experience, where the project is one ongoing conversation coordinated by Claude. Anyone able to open the project can read it from the URL: it's the text after `/project/`, ending before any question mark. When a classic project, which bundles chats, is upgraded to this experience, the upgraded project has its own ID, and new work runs there. Keep that in mind when setting Claude Enterprise project tags, labels such as `cost_code`, through the beta Admin API.